Context editing on the Claude API is reached from Java through the beta endpoint, `client.beta().messages()`, not through `client.messages()`. The builder call has the shape `.contextManagement(BetaContextManagementConfig.builder()...)`. Since the beta path draws its types from `com.anthropic.models.beta.messages`, that is where the Java SDK defines the class the call needs, and its fully qualified name is `com.anthropic.models.beta.messages.BetaContextManagementConfig`.